**Why many available Skills do not crowd Claude's context**

An agent built on the Claude Platform can have many packaged procedures available and still keep a lean context. The reason is that the full instructions are not loaded at the start. Initially the agent sees a name and a description for each one, and it pulls the complete contents into context after judging that a procedure applies. These packaged procedures are Skills, and this two-stage behavior is their progressive loading.